**My parser reads `actor.email_address` on every Claude Code Analytics API record and just crashed. Doesn't every record have an email?**

No, because the `actor` field has two shapes. It identifies whoever performed the Claude Code actions, and that can be either a user or an API key. Check `actor.type` first:

- When it is `user_actor`, read `email_address`. This covers users who authenticate through OAuth, the most common case.
- When it is `api_actor`, read `api_key_name`. This covers users who authenticate with an API key.

A user record in the Claude Code Analytics API looks like this:

```json
"actor": {
  "type": "user_actor",
  "email_address": "developer@example.com"
}
```

Branch on `type` in your parser, and use the key name as the identifier for `api_actor` records.